`docs/specification/draft/` and `docs/docs/draft/` are the two folders that receive fixes in the Model Context Protocol (MCP) specification repository. A fix to the specification goes in `docs/specification/draft/`, and a fix to one of the versioned guides goes in `docs/docs/draft/`. The repository also has dated folders, but those hold released versions, so a contributor preparing a fix edits the draft copy.